Four things are billed as input on the request that follows a tool call in the Claude Messages API: the tool, the question, Claude's call and the tool's result. That makes it larger than the opening request. An example with `claude-opus-5-6` and a weather tool counts 610 tokens in and 74 out for the first request, then 720 in and 41 out for the second. Those counts are read from `input_tokens` and `output_tokens` in each response's `usage` field.